While probing a company's build pipeline, a penetration tester submits a marketplace entry whose address points at an internal machine by its numeric IP. He wants to see whether the check can be tricked into connecting to it.

The `validate-plugins` GitHub action in `anthropics/claude-plugins-community` has an SSRF (server-side request forgery) guard for this. Before any clone, the URL host is checked against the `allowed-hosts` input, an allowlist for clone hosts whose default is:

```
github.com gitlab.com bitbucket.org
```

Bare IP addresses are always rejected. His entry is therefore refused before a clone takes place. A team whose plugins live on a different named host would change the `allowed-hosts` input, but a bare IP address would still be rejected.